**Q: I'd like to pass my own app-level signals between participants using the Zoom Video SDK on Windows. I heard there's a channel for this that tops out at 60 messages a second. Is that accurate?**

It is. The command channel, `IZoomVideoSDKCmdChannel`, provides custom signaling with a maximum of 60 messages per second, according to the Windows API reference in the partner-built Zoom plugin (`anthropics/knowledge-work-plugins`). You obtain it by calling `getCmdChannel()` on the `IZoomVideoSDK` object. It has two sending methods. To reach a single user, call `sendCommand(user, command)`. To broadcast to all participants, call `sendCommandToAll(command)`. Each returns a `ZoomVideoSDKErrors` value.